**`grep` and `read` tool configs in `anthropic_beta_agent`**

`tools.agent_toolset_20260401.configs.grep` and `tools.agent_toolset_20260401.configs.read` are nested schemas of the `anthropic_beta_agent` data source, which retrieves a Claude Managed Agents agent through the Anthropic Terraform provider (public beta). Both blocks have the same shape, with two read-only attributes: the Boolean `enabled` and `permission_policy`, the permission policy for tool execution.

```
tools.agent_toolset_20260401.configs.grep.enabled
tools.agent_toolset_20260401.configs.grep.permission_policy
tools.agent_toolset_20260401.configs.read.enabled
tools.agent_toolset_20260401.configs.read.permission_policy
```